For a law school clinic whose primary goal is learning, Anthropic's legal-clinic plugin offers a mode in which students do all the drafting themselves. The skill responds with Socratic questions and feedback, generates no work product, and holds back a model until two attempts have been made. The setup interview rates this mode slowest and most pedagogical among its three options. On the pedagogy dial in `/legal-clinic:cold-start-interview`, the mode is named Teach.